The controller of a family holding group keeps separate books for a property company and an operating company. Each month the two owe each other money, and he has to post matching entries in both sets of books. He also wants to see a third company's figures without risking any edits to it.

Meridian Connector for QuickBooks, a Claude marketplace plugin, can connect multiple QuickBooks Online companies to the same agent. Its listing describes this as "great for booking intercompany JEs", meaning journal entries between related companies. Access is chosen separately for each company, either read-only or read-write. The controller can give read-write access to the property and operating companies, where entries get booked, and read-only access to the third, which Claude can then read but not write to.